**Quick Start steps of claude-code-security-review**

The Quick Start workflow of the claude-code-security-review GitHub Action has two steps. The first is `actions/checkout@v4`, given a `ref` expression and `fetch-depth: 2`. The second invokes the action from its `main` branch, turning PR comments on and passing the API key from a secret named `CLAUDE_API_KEY`.

```yaml
    steps:
      - uses: actions/checkout@v4
        with:
          ref: ${{ github.event.pull_request.head.sha || github.sha }}
          fetch-depth: 2

      - uses: anthropics/claude-code-security-review@main
        with:
          comment-pr: true
          claude-api-key: ${{ secrets.CLAUDE_API_KEY }}
```